**The public connector directory**

The connector directory is a public listing in which an MCP server can appear, and Anthropic maintains a submission guide for getting listed there. The `build-mcp-server` skill in the `mcp-server-dev` plugin names the directory in its table on connecting users to a deployed remote streamable-HTTP server. The other two rows of that table cover Claude Code and the pair Claude Desktop and Claude.ai.